Someone building an engineering-homework helper on Claude Mythos Preview uses extended thinking (`thinking.type: "enabled"`) for real questions. Their startup call that primes the big system prompt has to leave that setting out, and they can't tell whether the call does anything useful.

The startup call is a Claude API cache pre-warm, a `max_tokens: 0` request that writes the prompt cache without generating a reply. It omits extended thinking because the API rejects that combination. Whether the resulting entry still serves the real traffic depends on where the model renders the thinking configuration in the prompt, and that position isn't documented per model.

The answer has to be measured. Send the pre-warm, then send the first real request and look at its `cache_read_input_tokens` value, which shows whether the pre-warmed entry was read. The same check applies to Claude 4.6 and earlier models, which also accept extended thinking.